Capturing what a technician learned from a fixed problem, while the detail is still fresh, means writing the resolved issue up as a Knowledge Base article. A Claude marketplace listing names this as a use and shows create and delete tools for three items: `create_kb_document` and `delete_kb_document`, `create_kb_draft` and `delete_kb_draft`, `create_kb_folder` and `delete_kb_folder`. They are part of the LogMeIn Resolve connector for Claude.